To save typing, a university systems administrator named Aiko tries to cover a whole domain with one wildcard entry, `*.example.com`, when she stores a token for Claude. The API answers with HTTP 409, though she never added that entry before.

Aiko is using Create Bundle Credential, the beta Claude Tag endpoint at `POST /v1/organizations/claude_tag/bundles/{bundle_id}/credentials`. The response's `error.details.error_code` is `credential_host_in_use`. It appears when the request's `allowed_hosts` covers a host that a read-only credential of the same Bundle also covers. A read-only credential has `read_only` set to true: the API cannot update or delete it, and a person changes it in claude.ai. Her wildcard covers the hosts under the domain, including one that such a credential already covers. She can list narrower hostnames that avoid the overlap, or change the read-only credential in claude.ai.